Searching the agent's last message for phrases like "I can't" is how a screenwriting assistant currently decides whether a scene request was cut short. The developer wants a dependable signal in the Rust service, which runs each request in a Claude Managed Agents session (beta).

The `SessionStatusIdle` event has it. Its optional `stop_details` field is the place to learn that the session stopped early, for example because of a refusal, and `details.kind()` names what happened. The same event's `stop_reason.kind()` gives the stop reason.

```rust
use anthropic::types::beta::sessions::events::BetaManagedAgentsStreamSessionEvents as Event;

while let Some(event) = stream.try_next().await? {
    match event {
        Event::SessionStatusIdle(idle) => {
            if let Some(details) = &idle.stop_details {
                eprintln!("Stopped early: {}", details.kind());
            }
            if idle.stop_reason.kind() != "requires_action" {
                println!("Stopped: {}", idle.stop_reason.kind());
                break;
            }
        }
        Event::SessionStatusTerminated(_) => break,
        _ => {}
    }
}
```

An idle with the reason `"requires_action"` is not an exit, so the loop continues past it.